`skills/code-standards/SKILL.md` in the sample `code-quality` plugin, the standard example from the plugin-dev plugin's plugin-structure skill in anthropics/claude-plugins-official, opens with YAML frontmatter, the block of metadata between `---` lines. It has three fields: `name`, `description` and `version`.

```markdown
---
name: Code Standards
description: This skill should be used when reviewing code, enforcing style guidelines, checking naming conventions, or ensuring code quality standards. Provides project-specific coding standards and best practices.
version: 1.0.0
---
```